Adverse event rates are compared between arms only descriptively in protocols from the clinical-trial-protocol skill in Anthropic's anthropics/healthcare repository. No formal test is run, although a clinically relevant risk difference may be computed. Percentages use the safety population, participants with at least one dose, as denominator. Events are coded in the MedDRA terminology by System Organ Class and Preferred Term, and tabulated as any event, treatment-related (Possible, Probable, Definite), Grade 3-4 on the CTCAE severity scale, serious, leading to dose reduction or discontinuation, or fatal (Grade 5). These rules are in subsection 9.4.4, Safety Analyses.